**Five primitives, four string formats, no nesting**

Five primitive kinds (`string`, `number`, `integer`, `boolean`, `enum`) and four string formats (`email`, `uri`, `date`, `date-time`) are all that a form requested by an MCP server mid-tool-call can use. The enclosing object has to stay flat, which rules out nested objects and arrays of objects. Labels on the form come from each property's `title` and `description`. These are the schema constraints of elicitation, which the `build-mcp-server` skill in Anthropic's `mcp-server-dev` plugin describes as deliberate, to keep forms simple.